An events coordinator who writes his own scripts wants to automate webinar setup and pull attendance-style reports from Zoom. He has a code generator ready and asks whether Zoom's published API description includes the areas he cares about.

The partner-built Zoom plugin's OpenAPI reference, part of the anthropics/knowledge-work-plugins repository, lists what the official OpenAPI specs cover: Meetings, Users, Accounts, Groups, Reports, Webinars, H.323 Devices and IM Groups. Webinars and Reports are both on that list. The reference stresses, however, that these eight areas make up only a small subset of Zoom's 600+ endpoints. The v2 spec has about 103 endpoints, is deprecated, and was last updated in November 2018, so even within a covered area the description may be outdated. For new endpoints, the reference's workaround is to supplement the generated client with manual API calls.